**Q: What happens when I file a GitHub issue that Warp's triage agent handles?**

A: Filing a new GitHub issue is the trigger for Warp's issue triage agent. A GitHub Action fires the agent, which analyzes the issue for complexity and feasibility, assigns labels and suggests a direction for the fix. The agent runs off an inner skill file. In Warp's design, the inner skill is the file that holds an agent's domain knowledge and instructions, and for triage it covers what each label means and how to research the codebase before acting. This agent is the example that Anthropic's August 26, 2026 article uses to demonstrate Warp's self-improving skills framework.